# Reference: values that must match in MCP authorization

Many failures in Model Context Protocol (MCP) authorization come from two strings that differ slightly. The table lists each pair for an OAuth-protected MCP server.

| Value | Must match | Symptom of a mismatch |
| - | - | - |
| `issuer` in the authorization server metadata | The Protected Resource Metadata (PRM) document | The client refuses to start the flow |
| `client_id` in a client metadata document | The document's own URL, trailing slash included | The document is invalid |
| Redirect URI in the request | An entry in `redirect_uris` | The document is invalid |
| Server URL registered at the authorization server | The `resource` value clients send, with path and any trailing slash | Rejection, possibly as `invalid_target` |
| Token `iss` | The configured `ISSUER` | Every token gets `401` |
| Token `aud` | The expected audience | Every token gets `401` |

Several rows need a remark. A client that won't begin the flow may also be reacting to a missing `code_challenge_methods_supported` field in the authorization server metadata, because some clients tolerate its absence and others do not connect.

For redirect URIs on a loopback IP address, authorization servers should allow any port, although some compare the port too.

To inspect `iss` and `aud`, decode a test token. The example servers in MCP's authorization guide expect the audience `http://localhost:3000/mcp`. When both claims are right, verify that the two servers' clocks agree. Tokens that aren't JWTs call for opaque-token handling.